With little time left in the session, Farah still has no data for her agent, a help desk for a fictional camping-gear rental shop. She has been typing sample customers and complaints from scratch and keeps mistyping field names.

The freeform breakout of Anthropic's Agent SDK workshop has an easier route. Its data directory, `02-breakouts/freeform/data`, is intentionally empty, and the easiest way to fill it is to copy the data directory from another breakout that is close to the use case. The workshop's example command copies the data of the customer-support breakout:

```bash
cp ../customer-support/data/* .
```

The next step is to edit the copied JSON so that it matches the new scenario. A rental shop's help desk is close to customer support, so Farah starts from that data and rewrites the content to be about tents, stoves and late returns.